Nadia, an accounts payable clerk, compares screens with a colleague from IT and thinks that her Claude account is broken. His organization settings list groups and roles, while hers show only the pages for invoices and spending.

Her account is working as designed. On the Claude Enterprise plan, a member whose role is set to "Custom" gets administrative access from admin permissions, each covering one area at "No access," "Can view," or "Can manage." When a member lacks a specific admin permission, that section doesn't appear in their organization settings. They see only the sections that their permissions cover.

Nadia's role grants Billing, which opens the Billing and Usage pages. The Groups and Roles pages require Identity & Access. If she needs to read them, someone who manages roles can set that area to "Can view" on the Permissions tab under Organization settings > Roles.